Someone writing a fantasy-sports helper in Go lets the SDK run player-stat lookups for Claude while the commentary shows up live. She wrote a single loop over the output and found that each item is a sequence of events and not one event.

The beta streaming tool runner of the Anthropic Go SDK, which builds each message and runs its tool calls, is consumed with two nested range loops. The outer loop ranges over `runner.AllStreaming(ctx)` and yields `events`. The inner loop ranges over `events` and yields each `event`. Both levels also yield an `err`, and both are checked.

```go
// tools is a []anthropic.BetaTool; params is a BetaMessageNewParams
runner := client.Beta.Messages.NewToolRunnerStreaming(tools, anthropic.BetaToolRunnerParams{BetaMessageNewParams: params, MaxIterations: 5})
for events, err := range runner.AllStreaming(ctx) {
    if err != nil { log.Fatal(err) }
    for event, err := range events {
        if err != nil { log.Fatal(err) }
        fmt.Print(event.Delta.Text)
    }
}
```

Her display code belongs in the inner loop.